When a permission callback in a Python Agent SDK application never sees a certain tool call, the call may have been approved earlier. An entry in `allowed_tools`, an allow rule in settings, or the permission mode can each approve a call so that no prompt arises. With the options below, a file edit that `acceptEdits` approves or a call that the `Read` entry approves simply runs:

```python
options = ClaudeAgentOptions(
    allowed_tools=["Read"],
    permission_mode="acceptEdits",
)
```

Only calls that permission evaluation resolves to a prompt reach the callback, `can_use_tool`, which stands in for the interactive prompt.